Claude Enterprise admins can decide how much thinking a role's new conversations begin with on that role's default model. They either accept Anthropic's recommendation or name a particular level, and the choice must stay at or below the effort cap, the maximum allowed for that model. The setting is on the Models tab under Organization settings > Roles after selecting a role, and it is called the default effort level.